A code reviewer at a flower wholesaler spots `mcp-tunnels-2026-06-22` in a pull request. The author put it on the call in which Claude looks up stem counts on a private server, reasoning that a privately routed server must need its own beta.

It doesn't. The server sits behind an MCP tunnel, the Claude Platform research preview that links a workspace to private Model Context Protocol (MCP) servers. The Messages API treats such a server like any other remote MCP server: the request body and the `anthropic-beta` header follow the standard MCP connector format, for example with the `mcp-client-2025-11-20` beta. Only `url` is specific to the tunnel. In the Python SDK, the relevant arguments to `client.beta.messages.create()` are:

```python
mcp_servers=[
    {"type": "url", "url": "https://stock.YOUR_TUNNEL_DOMAIN_HERE/mcp", "name": "stock"}
],
tools=[{"type": "mcp_toolset", "mcp_server_name": "stock"}],
betas=["mcp-client-2025-11-20"],
```

The `mcp-tunnels-2026-06-22` beta is a separate one, used by the Tunnels API.